The head of IT at a publishing house suspects that staff wait too long for an answer after asking for a connector. She asks an engineer to measure the turnaround.

Two timestamps from the Claude API's List Connector Request Requesters endpoint (`GET /v1/organizations/connector_requests/{directory_connector_id}/requesters`) supply the measurement. In each entry, `created_at` records when the member asked and `resolved_at` records when the request was decided. Both are RFC 3339 datetime strings, for example `"2019-12-27T18:11:19.117Z"`. The engineer parses both and subtracts. While a request's `status` is `pending`, `resolved_at` is null, so his script skips those entries or filters with `status[]` set to `approved` and `denied`.

Access depends on the beta header `anthropic-beta: ce-connectors-2026-09-16`, without which the call returns `404`. The beta Connectors API serves Claude Enterprise organizations only, not Claude Platform (Claude Console) organizations or organizations with HIPAA readiness enabled.